**Forum answer: "Our Bedrock ZDR status says `enabled`. Can we route customers now?"**

> We accepted the Platform Zero Data Retention terms and opted our AWS account in to `anthropic-zdr-platform`. Is zero data retention (ZDR) ready for our eligible customers, and does it include the user profiles that we made for them?

Not yet, and no. The status `enabled` means that the account is opted in, and on Amazon Bedrock several steps remain.

First, check the Claude models that you use. Then, where it's allowed, set the retention mode to `none` so that Amazon Bedrock blocks any model that would store requests or responses. On the `bedrock-runtime` endpoint, note the current mode and then run this AWS CLI command in every region that you use:

```bash
aws bedrock put-account-data-retention --mode none --region us-east-1
```

Run it only in accounts that have ZDR. Skip it and contact your Anthropic account team if a checked model's `allowed_modes` doesn't include `none`, or if the account or project serves Claude Fable, which this mode can block. With Enterprise Frontier Safeguards set up on the account or a project, ask the account team beforehand. The `bedrock-mantle` endpoint needs its own change.

Next, ask the account team to confirm that ZDR is on. Routing waits for that confirmation. When you do move eligible customers' traffic into the account, put each customer's user profile ID in the request body.

As for the profiles, ZDR doesn't cover them, even when it covers the requests that carry their IDs. They never depended on the terms either: a company can create user profiles and send their IDs without accepting the terms.